The Terraform file from the Claude Console's **Connect storage** dialog builds Enterprise Frontier Safeguards (beta) customer-owned storage on Amazon S3. It needs Terraform 1.5 or later and version 5 or 6 of the AWS provider. Save it unedited in an empty folder, since Terraform loads every `.tf` file there, and confirm that this shows your bucket's AWS account:

```bash
aws sts get-caller-identity
```

From that folder, run the dialog's prefilled commands. Read the plan before typing `yes` on this and every later apply, and stop if the first plan shows anything to destroy.